Every Sunday evening, Amara, who manages a community theatre, tries to plan the week's social posts about the upcoming play. This season the board also wants her to promote the show through people who make online content for their own audiences. She would prefer to handle both jobs in the place where she already works with Claude.

The Hermoso plugin, found in the Claude plugin marketplace, covers both tasks according to its listing. It says a user can "publish and schedule your own posts" and "run creator campaigns" from Claude. Publishing suits an announcement Amara wants out now, and scheduling suits the posts she plans ahead for the week.

Hermoso's listing describes seven connections in one plugin, and two of the ones it names match her needs: Social Scheduler and Creator Campaigns. The posting it describes applies to the user's own posts.